**Ticket: staging readiness for customer-paid Claude usage**

**Goal.** Prove that Linked billing, which charges Claude API requests to a customer's own Claude organization after the customer approves our OAuth app, bills the organization we expect. No real customer is involved yet.

**Acceptance criteria**

1. *The app is complete.* It has all three things that linking and billing require: client authentication, an operator service account (the identity our back end sends requests as), and a default workspace.
2. *Config holds our own identifiers.* The client ID and redirect URI are copied from the app's page in the Claude Console, replacing any sample values.
3. *A test customer exists.* This is a second Claude organization that we own. Having two organizations lets us see which one pays.
4. *The test customer can pay.* It must pay Anthropic directly, either through invoiced billing or with credit that can pay for these requests.
5. *An approver is named.* This test user holds the Admin or Billing role in the test customer's organization and approves on its behalf.
6. *The approver is allowed in.* Their Claude email address is on the app's **Test users** list. Until the app is live, nobody outside that list can link it.

**Risk to record.** Claude Platform OAuth is a Beta Service, meaning prerelease software under our agreement with Anthropic (such as the Commercial Terms of Service) and the Service Specific Terms. Endpoints, parameters and behavior can change during the beta, and it might not be suitable for production use.